**Auto mode on Bedrock, Agent Platform, Foundry, and Claude apps gateway**

Auto mode is the Claude Code permission mode in which a classifier model reviews actions instead of prompting you. It is available by default on Amazon Bedrock, Google Cloud's Agent Platform, Microsoft Foundry, and signed-in Claude apps gateway sessions. It works there with Claude Opus 4.6 or later, Sonnet 4.6 or later, Haiku 5.5, and the Fable models. Opus 4.6 and Sonnet 4.6 need Claude Code v2.1.328 or later, and Haiku 5.5 needs v2.1.293 or later. On an earlier version, an interactive session with one of those three models may start in Manual mode; updating Claude Code fixes that.